Claude's Message Batches API takes many Messages requests at once, processes them asynchronously, and charges 50 percent less than standard API prices. It has no model restriction: every Claude model can be used for batch processing, from Claude Haiku 5.5 and Claude Sonnet 5.6 to Claude Opus 5.6 and Claude Fable 5.2. Each request in a batch names its model in the `model` parameter, for example `claude-opus-5-5`. Results are retrieved after processing has ended for all requests, and most batches finish in under 1 hour.